**Q: I picked a Canva carousel template with five photo spots but only gave one photo. What will the canva-creator skill do?**

It pauses and asks you. The skill, from Anthropic's small-business plugin, has Claude build a gap table with one row per slot per design and columns for date, slot name, slot kind, available asset and status, so an unfilled slot shows up as **MISSING**.

When a template has more image slots than the brief has photos, Claude offers three choices: reuse the same photo across all the slots, send more photos as file paths, or pick a simpler template with fewer slots. No generation calls are made until you choose. The skill's reason is that generating with empty slots produces designs full of Canva's default landscape placeholders.